# Questions and answers: the parenthetical reasons in Claude Code's `/tui` refusal

Running `/tui` to change renderers restarts Claude Code. When the session has restrictions that the new process can't receive, Claude Code prints `Cannot switch renderers in this session` and gives a reason in parentheses.

**Which startup flags produce `launch flags: a custom system prompt, a tool allowlist, or restricted settings`?**
Flags that Claude Code doesn't hand back to the restarted process. Among them are `--permission-prompt-tool`, `--setting-sources`, an allowlist given with `--tools`, and the prompt flags `--system-prompt`, `--system-prompt-file` and `--append-system-prompt-file`.

**I started with no flags. What does `permission rules set for this session only` mean?**
A hook or an SDK caller sent a permission update that added deny or ask rules with the `session` destination.

**Do allow rules scoped to the session block the switch as well?**
They don't. The restart discards them, and Claude Code asks for permission again afterward.

**Why can't ask rules carry over like other rules?**
Claude Code passes rules back as `--allowed-tools` and `--disallowed-tools`, but ask rules have no flag. When a hook's or SDK caller's update adds ask rules alongside those, the reason reads `ask-before-running rules with no command-line form`.

**What does "cannot carry intact" refer to?**
It appears in two forms, `permission rules a command line cannot carry intact` and `added directories a command line cannot carry intact`. In both, a permission update added a rule or a directory path during the session, and the restarted process's command line can't hold that text as the same value.